**When the server's Service is `cma-onprem`**

A new Kubernetes install of self-hosted Claude Managed Agents names the server's Service `cma-server`, but some installs call it `cma-onprem`. On those, setting up the `closed` egress mode takes `cma-onprem` both in the `kubectl get svc` lookup that prints the server's cluster IP and in the `name` value of the host entry under `egress.closed.hosts`. To see which case is yours, open the server values file: the line `earlierNames: true` means `cma-onprem`.